To set up a new container for a Managed Agents agent's memories on Amazon Bedrock, a developer sends an HTTP POST to the regional Bedrock host, `https://bedrock.$AWS_REGION.amazonaws.com`. The path to append is `/anthropic/v1/memory_stores`. This operation belongs to the beta part of the Claude API and is named Create a Memory Store.

```
Host:   https://bedrock.$AWS_REGION.amazonaws.com
Method: POST
Path:   /anthropic/v1/memory_stores
```